**Annotated snippet: what is fixed and what is free in a Claude citations call (Python SDK)**

The request below asks Claude about a short museum notice and turns on citations, so that the answer comes back with the passages that support it.

```python
client = anthropic.Anthropic()

response = client.messages.create(
    model="claude-sonnet-5-6",
    max_tokens=1024,
    messages=[
        {
            "role": "user",
            "content": [
                {
                    "type": "document",
                    "source": {
                        "type": "text",
                        "media_type": "text/plain",
                        "data": "The museum opens at nine. It closes on Mondays.",
                    },
                    "title": "Visitor Notice",
                    "citations": {"enabled": True},
                },
                {"type": "text", "text": "When can I visit?"},
            ],
        }
    ],
)
print(response)
```

**`client.messages.create` is the fixed part.** This is the Messages API, the sole API listed for citations. Managed Agents shows the feature as Not available, so this task cannot be rebuilt there with citations intact.

**`model` is free to change.** Replacing `claude-sonnet-5-6` with `claude-opus-5-6` or `claude-haiku-5-5` keeps citations available, because the feature excludes no model.

**The endpoint matters for data handling.** The HIPAA and zero data retention statuses of citations name one applicable endpoint, `/v1/messages`. Both statuses are Eligible, and the zero data retention status adds that restrictions apply to Covered Models.

**The feature also exists beyond this client.** The snippet is written for the first-party Claude API. A team on AWS can obtain citations in the Messages API with all models through Claude Platform on AWS, Amazon Bedrock, or Amazon Bedrock (bedrock-runtime). The code here does not show how to connect to those routes.